**When a request setting stops applying to current Claude models**

Some request parameters lose their relevance as Claude models change. From time to time Anthropic responds by deprecating such a parameter, in addition to deprecating older models. For a developer, keeping a Claude API integration working means reviewing the parameters it sends along with the model ID it names. Anthropic lists these changes as API parameter deprecations, each with a status, a behavior and a recommended replacement.